Marcus pushed a fix for a flaw flagged on his pull request, and the finding no longer appears in the new scan. His reviewer wants evidence that it is gone.

The ci-review skill, run by the GitHub Action of the Claude Security plugin for Claude Code, re-checks such cases. Its probe file lists `previous_findings`. For each entry with no matching `claudeSecurityPluginFindingId` and `line` in the new `CLAUDE-SECURITY-RESULTS.jsonl`, it reads the code there with the Read tool. It then writes `CLAUDE-SECURITY-PREVIOUS.json` into the report directory, a JSON array of objects shaped like this:

```
{"claudeSecurityPluginFindingId": "<id>", "line": <the entry's line>, "status": "fixed" | "not_reassessed", "note": "<one sentence>"}
```

The status is `fixed` only when the code was read and the flaw is gone. Otherwise it is `not_reassessed`, and the note says whether the skill could not tell or the flaw is still there.